Oskar builds developer tooling, and his customers use several different AI clients. He publishes usage guidance next to his server, but he worries that it reaches only some clients and drifts out of date whenever his API changes.

As of April 22, 2026, the Model Context Protocol (MCP) community was actively working on an extension aimed at this. It would deliver skills, the procedural knowledge of how to use a server's tools, directly from MCP servers. The goal was to make the skill-and-server pairing portable across every client. A client would inherit the relevant expertise automatically, versioned with the API it depends on. The extension was still in progress at that date, and Anthropic said it expected the pattern to see broad adoption as the extension stabilizes.